**Q: First request to an MCP server, no token, got a 401. Did I break something?**

No, that is how the example authorization discovery flow starts in the Model Context Protocol (MCP) specification, version 2026-07-28. The client deliberately sends an MCP request without a token, and the MCP server answers with HTTP 401 Unauthorized.

That 401 response may include a `WWW-Authenticate` header, but your client cannot count on it. A server has to implement only one of two discovery mechanisms: a `resource_metadata` URL in that header, or metadata served at a well-known URI. Clients must support both, and they must be able to parse `WWW-Authenticate` headers and respond appropriately to a 401.